A private equity team that wants Claude to find companies and prepare outreach to their founders has a dedicated slash command for that work in Anthropic's anthropics/financial-services repository on GitHub. Its description reads "Source deals — discover companies and draft founder outreach". The command is `/source`, it ships in the private-equity vertical plugin, and its definition is kept at plugins/vertical-plugins/private-equity/commands/source.md. As with everything in the repository, its output is draft analyst work product for review by a qualified professional and is not investment advice.